`BetaRBACGroupMember` is the object that the Add RBAC Group Member endpoint of the Claude API returns. The endpoint adds a User to an RBAC Group through `POST /v1/organizations/rbac_groups/{rbac_group_id}/members`, and the Claude API reference lists it among the beta organization endpoints. Access is limited to Claude Enterprise organizations, as it is for the rest of the RBAC Groups API.